Someone typing commands in a shell to reorganize workspaces and a nightly job on a platform that has an identity provider look like very different callers. For managing a Claude Console organization, though, the same credential suits them both. Each fits a token with the `org:admin` scope, which is short-lived and acts as a person or a service account.